The auth reference of Anthropic's `build-mcp-server` skill sorts MCP server auth into three tiers. Tier 1 is no auth or a static API key. Tier 2, the preferred OAuth option, is OAuth 2.0 via a Client ID Metadata Document (CIMD). Tier 3 is OAuth 2.0 via Dynamic Client Registration (DCR). In Tier 1 the user provides a key once at setup and the server reads it from the environment. This works for local stdio servers, MCPB bundles (local servers packaged with their runtime) and remote servers alike.

```typescript
const apiKey = process.env.UPSTREAM_API_KEY;
if (!apiKey) throw new Error("UPSTREAM_API_KEY not set");
```